# Decision guide: will a folder's hooks run in Claude Code?

Command hooks in Claude Code execute shell commands with your full user permissions. They can access, modify, or delete any file that your account can reach, so you should review and test each command before adding it to your configuration. Claude Code also checks workspace trust before it runs any hook from a settings file, and the result depends on how the session was started.

**Are you opening an interactive session?** Then hooks from all settings files are held back until you accept the workspace trust dialog, either for the folder or for a parent directory whose trust extends to it. Your own `~/.claude/settings.json` is held back too.

**Is the session non-interactive?** SDK sessions, `-p` runs, `--init-only` runs, and sessions whose stdout is piped or redirected all fall in this group. No dialog appears, and the folder counts as trusted. Hooks in the repository's settings files therefore run even if you have never trusted that folder.

**Are you scripting `claude -p` over a repository that someone else wrote?** Take one of these precautions first:

| Approach | What to do |
|---|---|
| Inspect | Review the repository's `.claude/` settings files |
| Start bare | Launch Claude Code with `--bare` |
| Disable hooks | Pass `--settings '{"disableAllHooks": true}'` for that run |

**Is the hook defined in a project subagent's frontmatter?** The two session rules above describe settings-file hooks. Frontmatter hooks in a project subagent are subject to a stricter trust rule.